# How to revise a reviewed Google Doc with Claude for Google Workspace

A draft that comes back from reviewers often carries comments, suggestions, and several document tabs. Claude for Google Workspace, the beta Claude sidebar for Docs, Sheets, and Slides, can do the rewriting, but some parts of the review stay with you.

1. **Open the sidebar** from Extensions > Claude > "Open Claude".
2. **Keep the mode selector on "Ask before edits".** Claude's changes land as direct edits, not as suggestions. In this mode, which is the default, Claude describes what it is about to do and waits for you to click "Allow".
3. **Handle existing suggestions yourself.** Claude can neither accept nor reject them.
4. **Paste in the comments you want addressed.** Claude cannot read comments, so copy the text into the chat, for example: "A reviewer wrote 'lead with the recommendation'. Rewrite the executive summary to do that."
5. **Attach reference material if the revision depends on it.** A style guide or an earlier draft can be attached for Claude to read next to the open document. One message takes up to 20 files, with a ceiling of 30 MB for each document and 10 MB for each image.
6. **Arrange the tabs by hand.** Claude reads and edits the content of every tab, but creating, renaming, and reordering tabs are beyond it. If the appendix needs its own tab, create that tab first and then ask Claude to write in it.
7. **Close out the comment threads.** Replying to comments and resolving them are also things Claude cannot do, so finish those yourself after the edits.